While benchmarking model combinations for a spreadsheet-cleanup agent, a developer finds that Claude Opus 4.8 working under guidance from Claude Sonnet 5.5 runs fine. He flips the roles, expecting an Opus model to be allowed to guide a Sonnet model, and gets a `400 invalid_request_error`.

Pairings in the advisor tool (beta on the Claude API) have a direction. The executor does the task and the advisor supplies guidance. Sonnet 5.5 may advise Claude Opus 4.8 and Opus 4.7, yet neither of them may advise a Sonnet 5.5 executor.

With `claude-sonnet-5-5` in the request's top-level `model`, eleven advisors are valid: Claude Mythos 5.2, 5.1 and 5; Claude Fable 5.2, 5.1 and 5; Claude Opus 5.6, 5.5 and 5; and Claude Sonnet 5.6 and 5.5. For an Opus advisor, he should set the tool definition's `model` to `claude-opus-5-6`, `claude-opus-5-5` or `claude-opus-5`.